**Getting answers that draw on a team's own systems**

Mei manages customer support for a software company. Her team's information lives in a database and several work applications, and she keeps copying details from them into her conversations with Claude, Anthropic's AI model. She wants to know whether Claude can work with those systems instead.

Plugins are Anthropic's answer. According to Anthropic's Claude partners page, Claude can work with a user's tools, databases, and applications and give more relevant responses. The plugins that make this possible are powered by the Model Context Protocol, abbreviated MCP.

A variety of plugins is available to choose from. Mei can start at the "Plugins" entry on claude.com/partners, look through the selection, and check whether any match the database and applications that her support team relies on.